August 5, 2026 is the retirement date that Anthropic scheduled for one Opus model on the Claude API, in a deprecation notice dated June 5, 2026. The notice advised moving to Claude Opus 4.8. The affected model is Claude Opus 4.1, so the code to migrate is any request whose `model` is `claude-opus-4-1-20250805`.